An engineer on his company's Enterprise plan opens the Claude Desktop app, goes to **Settings > Cowork**, and finds only one choice under **Preferred browser**. He is about to reinstall the app to get the other.

The person to ask is his admin. That setting chooses between the two ways Claude Cowork uses the web: the built-in browser, which opens in a side panel of Claude Desktop, and Claude in Chrome, an extension that works in his own Chrome browser. On Team and Enterprise plans, the organization's owner controls whether each of them is available. On Enterprise plans, the built-in browser reaches users only where an owner has enabled it.

Anyone on a Team or Enterprise plan who doesn't see the built-in browser, or whose **Preferred browser** setting is missing an option, should contact their admin.